**Who decides whether Claude has memory**

Someone who opens Claude on the web, Claude Desktop, or Claude Mobile with a Free, Pro, Max, or Ultra plan does not need to switch anything on for Claude to save and use memory, because the feature starts enabled. A member of a Team or Enterprise organization cannot assume the same. For those two plans, the availability of Claude's memory feature is a decision made by the owners.